**Alert-rule proposals: format and default install mode**

Alert-rule proposals under the `oncall-setup` skill in Anthropic's oncall-kit must come in a paste-ready native form for the team's alerting tool: monitor JSON, Terraform, PromQL or UI steps. Prose is not acceptable, since a proposal is something a human can install in under a minute. In the default install mode Claude drafts and a human installs. The paste is the permission, and the kit stays fully read-only.